**Q: How much freedom does Claude have to write its own chart code when it fills in the S&P Global earnings preview report?**

The template doesn't allow custom chart code. The report template for the earnings-preview-beta skill in the S&P Global plugin (anthropics/financial-services repository) defines six Chart.js helper functions: `createRevEpsChart`, `createMarginChart`, `createRevGrowthChart`, `createAnnotatedPriceChart`, `createCompPerfChart` and `createPEChart`. A comment after the definitions tells Claude to use only these, leave them unrewritten, and avoid inline Chart.js code:

```js
// HELPER FUNCTIONS DEFINED ABOVE — DO NOT REWRITE THEM.
// Use ONLY these functions to create charts.
// DO NOT write custom inline Chart.js code.
```

Filling in a report therefore means calling the helpers with the company's labels and data.